**Review comments on a team's notes about EFS bucket roles**

An engineer summarized the IAM roles that Anthropic assumes in a customer-held Amazon S3 bucket for Enterprise Frontier Safeguards (EFS). A colleague compared the notes with the CloudFormation template and left four corrections. RoleDigest is the stack's 20-character naming value.

> "Any Anthropic account can assume the roles."

The ingest, read, maintenance, media-erasure and verify roles trust only account `804820989669`. The caller must also match this pattern and belong to Anthropic's AWS organization (`aws:PrincipalOrgID`):

```yaml
ArnLike: {"aws:PrincipalArn": "arn:aws:iam::804820989669:role/anthropic-storage-broker-*"}
```

The `o-xxxxxxxxxx` in the review-only copy is a stand-in for the organization ID, so that copy must never be deployed.

> "The source identity equals the role's suffix."

`sts:SourceIdentity` names the purpose of the call. It is `anthropic-efs-ingest`, `anthropic-efs-read` and `anthropic-efs-verify` for those three roles, but media erasure requires `anthropic-efs-purge`. Maintenance takes one of four: `anthropic-efs-maint-manifest`, `anthropic-efs-maint-rewrite`, `anthropic-efs-maint-reclaim` or `anthropic-efs-maint-backstop`.

> "The read role sees the whole bucket."

`anthropic-efs-${RoleDigest}-read` gets and lists objects and versions only under `slab/`, `media/` and `slab-manifest/`, plus the same folders under `safeguards-data/`. Its KMS permission is `kms:Decrypt`.

> "Every role can decrypt with the bucket's key."

`anthropic-efs-${RoleDigest}-media-erasure` has no KMS grant. It can call `s3:ListBucketVersions` and `s3:DeleteObjectVersion` for `media/` and `safeguards-data/media/`, and nothing more. The ingest, read and maintenance roles do hold KMS grants, but `kms:ViaService` must equal `s3.${AWS::Region}.${AWS::URLSuffix}`, which limits their use of the key to S3.